After every meetup he organizes, Deniz goes home with a notebook full of requests and complaints about Claude from freelancers and small shop owners. He wishes those notes could reach the people who decide what gets built.

Carrying that kind of perspective is part of the job in Anthropic's Claude Community Ambassadors program, which supports people who lead the Claude community in their city. Ambassadors bring their community's perspective to Anthropic's product teams. They also get access to pre-release features and to Builders Council sessions, which Anthropic presents as ways to influence what gets built. Anthropic groups these benefits under the heading "Shape the product." For Deniz, becoming an Ambassador would mean that the views gathered at his meetups have a route to Anthropic's product teams.